# Questions New Claude Cowork Users Ask About Files, Recurring Work, and Context

Claude Cowork, included in paid Claude plans, carries out multi-step tasks on a user's behalf. These answers suit a first training session or a drop-in office hour.

**Where does my finished work go?**
It goes into the folders you chose. With file access, you select the folders that Cowork may read from and write to, and deliverables are returned directly to them. Use the Claude Desktop app for work on local files. It is available for macOS, Windows, and Linux (in beta).

**I need the same summary on a regular basis. Must I start it by hand each time?**
No. A scheduled task can run automatically on a cadence that you pick. Scheduled tasks can also be run on demand.

**How do I keep related tasks together?**
Use a project. Projects gather related tasks into a workspace that holds its own files, context, and memory. Tasks for a product launch could live in one project and tasks for a hiring plan in another.

**Can Cowork carry context from one session to the next?**
The memory capability allows Cowork to retain context across sessions. In an enterprise, administrators evaluate how much persistent context fits the organization's data policies, so ask your admin what was decided.

**My work moves between several applications. Is there a capability for that?**
Office agents, also described as Claude across apps, lets Claude work across applications. Administrators weigh it by considering whether their teams' workflows cross application boundaries, so tell them if yours do.